Context editing on the Claude API (beta, header `context-management-2025-06-27`) is a form of server-side context management, meaning the API adjusts the conversation before Claude receives it. On models with preserved thinking, management of this kind never invalidates thinking blocks, the `thinking` content found in assistant turns. Client-side edits offer no such assurance: when an application alters an earlier turn itself, the thinking blocks in all of the assistant turns that follow can become invalid.